**Status lines thin out after raising effort**

A developer maintains a tool that audits spreadsheet formulas for accountants. It runs on Claude Opus 5.6 through the Claude API and prints a status line before each lookup. After she raised the effort setting, those lines appeared less often, and she suspected her rendering code.

The lines are progress updates, the short notes Claude writes between tool calls. Claude Opus 5.6, like the other supported models, produces fewer of them at higher effort, so her display may be working correctly. Claude can also skip the update before any given tool call.

She can keep the higher effort and request updates in the system prompt. To read them, the request needs `display: "updates"` and the `thinking-display-updates-2026-08-18` beta. With both, each `thinking` block containing text is a progress update. The default, `"omitted"`, leaves those blocks empty.